# How to tell who answered when Claude Fable 5.2 declines a request

Claude Fable 5.2 (`claude-fable-5-2`) can decline a request for safety reasons, and without further setup that request simply stops. The Claude API offers an opt-in beta, server-side refusal fallbacks, in which the `fallbacks` parameter names another model that re-runs the same request inside the same call. These steps use the Python SDK.

**1. Send the list of fallback models with a matching beta.** The array form accepts `server-side-fallback-2026-06-01` or `server-side-fallback-2026-07-01`. The scalar form, `fallbacks: "default"`, accepts only the second. The API answers any other `server-side-fallback-*` value with a 400.

```python
import anthropic

client = anthropic.Anthropic()

response = client.beta.messages.create(
    model="claude-fable-5-2",
    max_tokens=16000,
    betas=["server-side-fallback-2026-06-01"],
    fallbacks=[{"model": "claude-opus-4-8"}],
    messages=[{"role": "user", "content": "..."}],
)
```

**2. Read `stop_reason` before using the output.** A fallback model can decline too. If the final response still carries `"refusal"`, no model in the chain accepted the request: Claude Fable 5.2 declined it, and so did each fallback.

```python
fallback_ran = any(
    entry.type == "fallback_message" for entry in response.usage.iterations or []
)

if response.stop_reason == "refusal":
    print("Every model in the chain refused")
elif fallback_ran:
    print(f"Served by {response.model}")
```

**3. Keep the parameter out of batch jobs.** A request submitted through the Batches API is rejected if it includes `fallbacks`, so batch work cannot get this rescue by adding the parameter. Code that builds both direct and batch requests from one template should add `fallbacks` only on the direct path.